**A teammate sent me a Server Card as raw JSON. Do I have to host it somewhere before the Inspector can import it?**

No hosting is needed. In the MCP Inspector web client (2.21.0 or later), paste the JSON into **Import from registry config**. The first step of **Add Servers → Import from Server Card…** links to it, so you can get there from the card dialog.

A Server Card is the static JSON document describing a remote MCP server and its remotes, the endpoints with their URLs, headers and variables. **Import from registry config** configures those remotes the same way as importing from a card URL does. Use the URL-based import when you have a card URL, server URL or domain, and the paste route when you already hold the JSON.